A tabletop-game story generator dropped customer-paid usage last spring and absorbed the Claude API costs itself. Costs have grown, and the founder wants the old arrangement back. The old client ID is still in a config file, and he hopes to switch it on again.

The old arrangement was a Linked billing app (Claude Platform OAuth, currently in beta), which bills requests to organizations that customers link. He deleted it, and deletion is final, so that client ID stopped working for good.

Offering Linked billing again takes a newly created app, and three consequences follow. The new app has a different client ID, which his config must use. It begins in testing, where only named test users can link, until it is published and live. Each customer also has to link the new app, and the monthly spend caps they chose for the old one don't carry over.